When a Model Context Protocol (MCP) server on protocol version 2026-07-28 confirms that a client's `subscriptions/listen` subscription is established, its acknowledgment needs a parameters object. That object must contain a `SubscriptionFilter` under the key `notifications`, and it may also hold a `NotificationMetaObject` under `_meta`, a field that comes from `NotificationParams`. The notification's method is `notifications/subscriptions/acknowledged`, and the interface for its parameters is named `SubscriptionsAcknowledgedNotificationParams`.

```json
{
  "_meta": {
    "io.modelcontextprotocol/subscriptionId": "listen-1"
  },
  "notifications": {
    "toolsListChanged": true,
    "resourceSubscriptions": ["file:///project/config.json"]
  }
}
```